A homebrewing companion app lets a brewer log one batch after another in a single conversation with Claude, and by the fortieth batch the history is close to the context window, the limit on how much input the model can take at once. The developer wants the thread to keep going.

Compaction on Claude Platform is made for this. It automatically summarizes older context as the limit approaches, which extends the effective context length of a long conversation or agentic task. The automatic form, threshold compaction, is a beta feature of the Messages API: the request carries a token threshold, and the API writes the summary once input tokens reach it. To enable it, send the beta header `compact-2026-01-12` and add `{"type": "compact_20260112"}` to `context_management.edits`. The default threshold is 150,000 input tokens.